**Example wanted: Terraform agent that delegates to my researcher agent, with workflows off.**

Set `multiagent` on the delegating `anthropic_beta_agent`, a Claude Managed Agents resource in the Anthropic Terraform provider that calls a beta API:

```hcl
multiagent = {
  multiagent_20261001 = {
    subagents = {
      enabled = {
        predefined_agents = [
          { agent = { id = anthropic_beta_agent.researcher.id, version = anthropic_beta_agent.researcher.version } }
        ]
      }
    }
    workflows = { disabled = {} }
  }
}
```

Under `subagents.enabled`, `predefined_agents` lists the agents that this agent can delegate to. Writing `disabled = {}` inside `workflows` turns that setting off. If you later want workflows, replace it with the shape that `subagents` uses. There, `workflows.enabled.predefined_agents` lists the agents that a workflow can use, which is a separate list from the delegation one.